**Serving a text-only surface**

Some surfaces for a shopping or merchant agent have no way to display UI components. The answer in that case is to turn every presentation payload into text, with no exception for `present_suggestions`, and to leave the presentation tools in place. This rule governs agents generated on the anthropics/commerce-agents packages by the commerce-builder plugin's `/scaffold-commerce-agent` command, which associates it with the commerce-ui-tools skill.